**A Participant's Path Through the Protocol: Screening to Loss of Contact**

This sequence traces what FDA-Clinical-Protocol-Template.md asks a protocol to cover at each stage. The template belongs to the clinical-trial-protocol skill in the anthropics/healthcare GitHub repository and is a suggested format for NIH-funded Phase 2 and 3 IND/IDE trials.

**Screening.** Section 8.1 calls for the order of screening events, eligibility decision points and a time frame for screening, such as within 28 days prior to enrollment. Where a separate screening protocol is developed, its role in identifying participants is described.

**Enrollment and first administration.** Special conditions that must be achieved at these points are discussed, along with procedures for administering the study intervention.

**After administration.** Follow-up procedures such as vital signs are included, as are specifics of follow-up and unscheduled visits. The protocol notes any assessment that a specifically qualified person, such as a physician or psychologist, should perform.

**Early exit.** When a participant discontinues or withdraws early, the rationale should be captured during the final visit.

**A missed required visit.** In the customizable example text of Section 7.3, the site attempts contact, reschedules within an author-specified time frame, counsels on keeping the visit schedule and ascertains whether the participant wishes to and/or should continue.

**Continued silence.** The same example has the investigator or designee make every effort to regain contact. Where possible this means 3 telephone calls and, if necessary, a certified letter to the last known mailing address or local equivalent methods. Attempts are documented in the medical record or study file.

**Lost to follow-up.** The example applies this status once the specified number of scheduled visits has been missed and site staff cannot make contact. The participant is then considered withdrawn, with lost to follow-up as the primary reason.